A technical lead at a courier company has a list of needs for a new dispatch app: a map that drivers can interact with, address lookup, efficient routes, tracking of vehicles against defined areas, checked delivery addresses and a way to handle keys. Before choosing a tool for his team, he wants to know how much of that list one Claude plugin covers.

According to its listing in the Claude plugin marketplace, the Amazon Location Service plugin gives assistance across six capability areas:

1. Interactive maps with MapLibre GL JS
2. Places search and geocoding
3. Route calculation and optimization
4. Geofences and device tracking
5. Address verification
6. API key management

Each item on his list falls under one of the six, so his developers can ask Claude for help with any of them while building on Amazon Location Service.